**Our logs show `stop_reason: "max_tokens"` on a few Claude API runs. Flaky? Should I just try them again?**

It isn't flakiness, and an identical retry is the wrong move. That stop reason means the output reached your `max_tokens` cap and was cut off mid-thought. The model never sees the cap, so it cannot wrap up in time to fit under it. Record the response as a failed attempt rather than a usable answer, and don't resend it with the same cap. For agentic work, check whether the cap is too low: 64,000 is the value to use unless the target model's section of the Effort parameter documentation recommends another, and responses that large should be streamed.